A coding agent on Claude Managed Agents (beta) can be described with four pieces: a name, a model such as `claude-opus-5-6`, a system prompt and a configured agent toolset. Anthropic's Rust SDK gathers them in `AgentCreateParams` and sends them through the `create` method of `client.beta().agents()`, whose response carries the ID to keep and reuse.

```rust
use anthropic::types::beta::agents::AgentCreateParams;

// toolset: a BetaManagedAgentsAgentToolset20260401Params prepared earlier
let params = AgentCreateParams::builder().name("Coding Assistant").model("claude-opus-5-6").build()
    .system("You are a helpful coding assistant.")
    .add_tool(toolset);
let agent_id = client.beta().agents().create(params).await?.id;
```